At a car parts manufacturer, every developer's GitHub account is managed by the company. Amara is turning on automated pull request reviews, but the repositories don't show up in Claude's admin panel, and she has started hunting for an enterprise administrator to sign off on the connection.

That search isn't needed. For Code Review for Claude Code, an organization on GitHub Enterprise Cloud with Enterprise Managed Users (EMU) has no separate enterprise-level approval step. What matters is how Amara authorizes Claude: she does it while signed in with her managed account and with an active SSO (single sign-on) session.

She should also confirm in the GitHub organization's settings that the Claude GitHub App has access to the expected repositories. Code Review runs on Team and Enterprise plans, except where zero data retention is enabled.